**Getting a breakpoint just after a toolset's definition**

To end a cached tool-definitions prefix right after a toolset, a Claude API request marks the toolset as a whole. Per-member placement is unavailable: a `configs` entry for an individual member does not accept `cache_control`, because the members arrive as a single definition. With the computer use toolset, the developer therefore writes `cache_control: {"type": "ephemeral"}` on the toolset entry, and the resulting breakpoint follows the toolset's definition.